**`null` and a changed `type`: two routes to default values**

`null`, sent for a setting or field in a Claude Managed Agents update (beta) that keeps the `multiagent_20261001` type, restores the default for that item and for everything inside it, whatever was stored. This fragment returns `advisor` to its default, disabled:

```json
{
  "multiagent": {
    "type": "multiagent_20261001",
    "advisor": null
  }
}
```

A changed `type` works differently. When a setting arrives with a `type` other than the stored one, it replaces the stored setting, and any fields left out of it take their defaults. Amazon Bedrock doesn't support `multiagent_20261001`.